The two categories of MCP messages

Request-result messages and notification messages are the two main categories of message in the Model Context Protocol (MCP). The first category always comes in pairs, with a request followed by an expected result, as in Call Tool Request and Call Tool Result. The second is one-way: a notification, such as a Progress Notification, informs about an event and requires no response.